**`scripts/gen-proto.sh` in the openshell-policy reference**

`scripts/gen-proto.sh` is a code generation script in the openshell-policy reference, part of the anthropics/claude-quickstarts repository under `managed-agents/self-hosted-sandboxes/openshell-policy/`. Its input is the set of four NVIDIA OpenShell protocol definition files kept in `third_party/openshell/`, which were copied unchanged from OpenShell tag `v0.1.2`. Its output is the Python gRPC client in `src/cmapolicy/_proto/`.

```
input:  third_party/openshell/
script: scripts/gen-proto.sh
output: src/cmapolicy/_proto/
```